**Decision guide: can this workload use Claude's cache diagnostics?**

Cache diagnostics identifies where a request departed from an earlier one, so that a prompt cache miss can be traced to the model, system prompt, tools or message history. Four questions settle whether it fits.

**Which API makes the calls?** The feature belongs to the Messages API: you call `/v1/messages` with a `diagnostics` object. It is offered on the Claude API and on Claude Models on Google Cloud (Anthropic managed), and no model is excluded. Managed Agents does not support it.

**Do the paired requests share a home?** Each comparison refers back to an earlier response through `previous_message_id`. That earlier request needs to have run under the same organization and workspace. A pipeline that sends one turn from one workspace and the next from another will receive `previous_message_not_found`.

**What is retained?** For requests that include `diagnostics`, and only those, the API briefly holds a fingerprint of cryptographic hashes and token-count estimates, indexed by response `id`, confined to your organization and workspace, and used for nothing else. Prompt text and Claude's output text are not stored for this feature. Its zero data retention (ZDR) status is eligible but qualified, with restrictions for Covered Models. For HIPAA, it is not eligible.

**Can it break production traffic?** No. Diagnostics operates on a best-effort basis and will not block a request or cause it to fail. The cost of that design is that an answer is not guaranteed on each turn: the response reports `unavailable` when information is lacking, or `cache_miss_reason: null` when the comparison had not yet completed.